**Q: I'm using the Anthropic TypeScript SDK and want Claude's reply to appear as it's generated, but I also need the complete message afterwards. Do I have to stitch the chunks together myself?**

No. Call `anthropic.messages.stream({ … }, options?)`, which returns a `MessageStream` object. A `MessageStream` emits events that you subscribe to with `.on()`, has an async iterator that works with `for await`, and exposes helper methods that accumulate stream events into a convenient shape, such as the full message.

```ts
import Anthropic from '@anthropic-ai/sdk';

const anthropic = new Anthropic();

const stream = anthropic.messages.stream({
  model: 'claude-sonnet-5-6',
  max_tokens: 1024,
  messages: [{ role: 'user', content: 'What are the first 3 prime numbers?' }],
});

stream.on('text', (textDelta) => console.log(textDelta));
const message = await stream.finalMessage();
```

Here the `text` listener prints each piece as it arrives, and `finalMessage()` hands back the assembled message.